By the time a Claude request arrives at the HTTP client inside an Anthropic SDK, every registered interceptor has already inspected or replaced it. That holds when the HTTP client is one you supplied, for example through `fetch` in TypeScript or `option.WithHTTPClient()` in Go. These interceptors are called middleware, and replacing the HTTP client doesn't bypass them. The last middleware's next handler sends the request with whichever HTTP client is configured, so an annotation made in "before" code is on the request your custom client receives.